Oluwaseun is using the Claude Agent SDK to build an assistant that helps event planners draft schedules. It has nothing to do with code, so he wants full control over what Claude is told.

A custom system prompt string is the right option. He passes his own text as `systemPrompt` in TypeScript or `system_prompt` in Python, and the SDK sends only what he provides. This approach suits non-coding agents like his, and also any agent whose surface, identity or permission model differs from Claude Code's.

The trade-off is responsibility. None of the tool guidance or safety instructions in the `claude_code` preset, the prompt used by the Claude Code CLI, come along with a custom string. Whichever of those his scheduling assistant still needs, Oluwaseun has to write into his prompt himself.